An insurer's phone number and opening hours are scattered through the prompt text of its Python chatbot built on Claude, and the developer needs a clear home for facts like these that rarely change.

One pattern is a string constant in `config.py` for the general company information (about text, product list, business hours, customer service number), with the content wrapped in `<static_context>` XML tags. A shortened version:

```python
STATIC_GREETINGS_AND_GENERAL = """
<static_context>
Acme Auto Insurance: Your Trusted Companion on the Road

Acme Insurance offers the following products:
- Car insurance
- Electric car insurance
- Two-wheeler insurance

Business hours: Monday-Friday, 9 AM - 5 PM EST
Customer service number: 1-800-123-4567
</static_context>
"""
```

Product information repeats the pattern in its own constants, such as `STATIC_CAR_INSURANCE` and `STATIC_ELECTRIC_CAR_INSURANCE`, each with the same tags. Changing the hours then touches a single block.